Twice a day, someone at a bakery chain exports oven schedules from an internal MCP server and pastes them into the Claude agent's prompt, because the server sits behind the company firewall. The agent's commands already run on a machine in that same network.

The pasting can stop. That machine hosts the worker for a self-hosted sandbox, the beta Claude Managed Agents feature that executes tool calls on your infrastructure. The worker can serve custom tools, meaning tools of your own, and these can include tools from an MCP server inside your network. The developer wraps the schedule server as custom tools and serves them from the worker, next to any others the bakery writes, such as a batch-size calculator.

This route skips MCP tunnels, the separate feature controlling how Anthropic reaches MCP servers in your network. Tool inputs and outputs still flow to Anthropic's side.